`client.messages.stream(...)` in the Claude API Python SDK (latest version) belongs inside `try`, together with the loop over `stream.text_stream`. An error that the API sends mid-stream surfaces as `anthropic.APIStatusError`. The handler compares `e.type` with the type it wants to handle, here `overloaded_error`, and passes anything else on with `raise`.

```python
client = anthropic.Anthropic()

try:
    with client.messages.stream(
        model="claude-opus-5-6",
        max_tokens=1024,
        messages=[{"role": "user", "content": "Explain tides."}],
    ) as stream:
        for text in stream.text_stream:
            print(text, end="", flush=True)
except anthropic.APIStatusError as e:
    if e.type == "overloaded_error":
        print("\nOverloaded:", e.api_message)
    else:
        raise
```